A logistics firm runs two services on the Claude API: a live chat for drivers and an overnight job that summarizes delivery logs. A developer wants to send a preparatory call ahead of both so that their first requests start faster.

That call is a prompt cache pre-warm, a `max_tokens: 0` request that writes the cached prefix early. It trades a cache-write charge now for lower time to first token (TTFT) on the next real request. The trade pays when all three conditions hold:

- First-request latency is visible to users, as in chat, voice or interactive use, not background jobs.
- The shared prefix is large enough that a cold write is noticeably slow.
- A moment exists before traffic: app startup, worker boot, post-deploy, or the start of a scheduled window.

The overnight job fails the first test. The driver chat qualifies if its prompt is large and it can warm at startup.